**Q: Once I finish the intake for a new matter in litigation-legal, I'm automatically working in it, right?**

No. The `matter-workspace` skill in Anthropic's litigation-legal plugin tells Claude not to auto-switch after `/litigation-legal:matter-workspace new <slug>`. The active matter, which determines whose context the plugin's skills use, stays as it was until you change it.

After intake the command creates three files. It writes `matters/<slug>/matter.md` from the skill's template, seeds `history.md` with a single "Opened" entry, and creates an empty `notes.md`. It then asks:

"Want to switch to `<slug>` now? (`/litigation-legal:matter-workspace switch <slug>`)"

To start work in the new matter, accept that offer or run the `switch` subcommand later.